A finance manager at an online pet supply shop is reviewing tools that the marketing team wants to add to Claude. One of them would connect to the shop's ad accounts. She has two questions: who is behind it, and has anyone confirmed that the developer is who they claim to be?

The tool is the PaidSync plugin, and its page in the Claude marketplace answers both. It is made by PaidSync, and its developer tier is Verified. The marketplace explains that label this way: "Verified plugins come from developers whose identity Anthropic has verified." The tier, as defined there, is a statement about the developer's identity. The same page files PaidSync under three categories, which are Marketing, APIs and Finances.